**Q: For ages I've hit Cmd+. to hide the sidebar in Claude Desktop, and now nothing happens. Did I break my keyboard settings somehow?**

Your settings are fine, because the shortcut itself is gone. Claude Desktop v2.9939.2 (2026-09-24) removed Cmd+. as a way to show and hide the sidebar, along with its Windows and Linux equivalent, Ctrl+. (Ctrl and the period key). The other shortcut for the same action was kept: press Cmd+B on macOS, or Ctrl+B on Windows and Linux, to show or hide the sidebar in Claude Desktop.